The "Other routes" section of the proof written by `/math-proof:siege`, a skill in Anthropic's math-proof plugin for Claude Code, is where stronger or further results belong when the judge does not adopt them as the goal. The judge is the sub-agent that plans each round and keeps a ledger of claims marked PROVED, REFUTED or OPEN. Under the plan brief, such results remain in that ledger as ordinary PROVED or OPEN lines.